Midway through an afternoon, Adaeze edited her Claude Code settings to change the effort level. Several unattended jobs had been started that morning, and she assumed she would have to delete and recreate them for the new value to apply.

On earlier versions the value was indeed locked in. Her jobs were background sessions, conversations dispatched from agent view (`claude agents`, in research preview) that run without a terminal attached, and their effort was fixed at dispatch. Claude Code v2.1.203 changed this: an effort inherited from the `effortLevel` setting began following later edits to that setting. The change was specifically about effort that a session inherited from `effortLevel`. Since Adaeze's morning sessions had taken their effort from that setting, her edit carried over to them on v2.1.203 without dispatching them again.